**How long does the prompt cache last in Claude Code? A coworker says five minutes, I've heard an hour.**

You're both right, because it depends on how you pay. On a subscription the cache lasts about an hour. On an API key, a cloud provider, or usage credits, it lasts five minutes. Subagents, the helpers Claude delegates work to, get five minutes unless you change it.

The lifetime matters because Claude re-reads old context on every turn. While the prompt cache is warm, that re-reading is discounted. After the cache expires, you pay full price for it.